Key rotation under Claude's customer-managed encryption keys (CMEK) refers to rotating the key material within the same key. The customer carries it out in its own key management service (KMS) and chooses when to do it. Claude requires no action for a rotation, and there is nothing to undo afterward. One precaution applies: earlier versions of the key should stay enabled.